**I've been assuming slide content can begin right where the subtitle placeholder ends. Does ppt-template-creator work that way?**

It does not, and it warns against that assumption. According to the ppt-template-creator skill in Anthropic's anthropics/financial-services repository, the content area does not always start immediately after the subtitle, because many templates have a visual border, line or reserved space there. Its recommended approach is to look at Layout 2, or a similar content layout that has an OBJECT placeholder, and take that placeholder's `y` position as the content start. In the skill's example, a subtitle ends at y=1.38" while the OBJECT placeholder starts at y=1.90". The 0.52" gap is reserved for a border or line, so nothing should be placed in it and content begins at 1.90".